Three warning signs point to a capability placed in the wrong part of an agent, according to Anthropic's Code with Claude 2026 Workshop W5. A subagent (a separate agent with its own context window) whose whole output is a single number should not be a subagent. Prompt text of the form "always do X before Y" should move into a skill. Tool output above 2k tokens calls for code execution. The StockPilot workshop names these checks its smell tests.